Some Claude Platform on AWS activity is logged in AWS CloudTrail with no data event setup on your part. Operations on webhooks, vaults, and workspaces are in that group, along with those on external keys, telemetry destinations, compliance, and rate limit increase requests. If you need to look up a webhook operation or a telemetry destination operation, search the default-logged category, which CloudTrail calls Management events.